The Compliance API's Delete project endpoint (Claude Enterprise only) can refuse a project in the new projects experience that has more than 5,000 sessions. The response is 409 Conflict, the same status it returns when a session blocks the delete. A call refused in this way deletes nothing.